**How do I rotate my MCP tunnel's token using the setup binary?**

Run `setup init` again with a different `--token-version` value. For MCP tunnels on Claude Platform (research preview), that flag is a change-detection string: a new value on a re-run triggers rotation of the tunnel token. It has no default, but the Helm chart and the Compose example both start at `1`. If your deployment began there, a re-run with `2` rotates the token:

```
docker compose run --rm setup init --output dir:/path --token-version 2
```

This example assumes that the required Claude API base URL comes from the `API_URL` environment variable.